A recipe-generation service asks Claude Opus 4.6 for quicker output. The calls succeed, yet text arrives no sooner than before, and the developer cannot see why.

Claude Opus 4.6 doesn't support fast mode, the option that raises output tokens per second through `speed: "fast"`. Unsupported models normally return an error, but this one behaves differently when the request includes the `fast-mode-2026-02-01` beta header: the call succeeds and runs at standard speed. The evidence is in the response, where `usage.speed` shows `"standard"`. One platform is an exception. On Claude Models on Google Cloud (Anthropic managed), the same Claude Opus 4.6 request returns a `400` error even with the header. To get faster recipes, the developer should switch to a supported model, such as Claude Opus 5.5 on the Claude API, and confirm that `usage.speed` reads `"fast"`.